The customer support agent in Anthropic's article "Building multi-agent systems: When and how to use them" (January 23, 2026) is an illustrative example of context protection. The agent must retrieve order history while diagnosing a technical issue. Working alone, it carries 2000+ tokens of irrelevant order history, which dilutes attention and reduces response quality. In the multi-agent version, a separate order lookup agent processes the full history and extracts a summary, so the main agent receives only the 50-100 tokens it actually needs.